"Why does it say forty people are waiting to join?" asked the manager of a wedding-planning app, looking at an internal status page. The developer had counted every row that came back from the organization's invitation list and labeled the total as outstanding.

The Claude Platform Admin API's invite list is broader than that. `client.organization.invites.list(limit=10)` in the Python SDK returns pending, accepted and expired invites together. Each has an `id`, an `email` and a `status`, so the page should group rows by `status`.

```python
import anthropic

client = anthropic.Anthropic()

for invite in client.organization.invites.list(limit=10):
    print(invite.id, invite.email, invite.status)

deleted = client.organization.invites.delete("invite_015gWxHNr6h6TdRPZTmuCGnn")
print(deleted.id)
```

An invite that is no longer wanted is deleted by handing its `invite_...` ID to `client.organization.invites.delete`, as the last lines show. The loop fetches further pages by itself, so `limit` only sizes each page.